**Q: I've got a Claude Managed Agents session ID. How do I actually send something into that session over HTTP?**

Use the Send Events endpoint of the Claude API, which is part of the Managed Agents beta: `POST /v1/sessions/{session_id}/events`. The session's ID is a string that goes in the URL path, and the JSON body carries an `events` array holding whatever you want delivered to that session. This curl call sends a single user message:

```bash
curl https://api.anthropic.com/v1/sessions/$SESSION_ID/events \
    -H 'Content-Type: application/json' \
    -H 'anthropic-version: 2026-10-21' \
    -H 'anthropic-beta: managed-agents-2026-04-01' \
    -H "Authorization: Bearer $ANTHROPIC_API_KEY" \
    -d '{
          "events": [
            {
              "content": [
                {
                  "text": "Where is my order #1234?",
                  "type": "text"
                }
              ],
              "type": "user.message"
            }
          ]
        }'
```

Even one event is wrapped in the `events` array.